Truncation is one way to keep a lengthy online manual from driving up input tokens when Claude retrieves it through the Claude API. The web fetch tool cuts text content that runs past a ceiling chosen by the developer, and the parameter that sets this ceiling is `max_content_tokens`. Real usage may land slightly off the figure. A manual served as a PDF is not shortened, because the cap covers text and not binary content.

```json
{
  "tools": [
    {
      "type": "web_fetch_20260318",
      "name": "web_fetch",
      "max_content_tokens": 50000
    }
  ]
}
```